A furniture retailer's product-copy agent needs a fresh Claude credential roughly every hour. The first draft of the renewal job keeps the new short-lived token, forwards it at once, and discards the rest of the response.

That draft loses something essential. In Linked billing on Claude Platform (Claude Platform OAuth is in beta), a refresh sent before the access token expires rotates both tokens. The response's `refresh_token` replaces the one you sent, so the next renewal depends on it. Store that new refresh token before using the new `access_token`. A lost refresh token means linking the retailer again. The earlier access token also stops working within a few minutes of the refresh, so the agent must switch over promptly. The corrected order is to refresh, save the new tokens, and then pass the new access token to the agent.